**If a user sends a slash command to my Managed Agents session, does the server expand it like the Agent SDK did?**

Don't count on the server for that. Once you move from the Claude Agent SDK to Claude Managed Agents (beta), slash commands and output styles are your client's job.

Your client has two points at which to apply them. The first is before it sends a `user.message` event, the event that carries the user's input to the session. A command such as `/review` can be turned into the full instruction there. The second is after it receives an `agent.message` event, which carries the agent's reply. That is where you can restyle the text before displaying it.